**Doing a risk review before launch. How mature is Linked billing, and which calls need special opt-in?**

Treat it as prerelease. Linked billing, which charges Claude usage in your product to a customer's own Claude organization, has beta status on the Claude API. It's part of Claude Platform OAuth, a Beta Service provided under your agreement with Anthropic, such as the Commercial Terms of Service, and the Service Specific Terms. Anthropic warns that endpoints, parameters, and behavior can change while the beta runs, and that the service might not be suitable for production use.

The opt-in is the beta header value `user-profiles-billing-2026-10-01`. Only requests that carry `billing_policy`, the body field that selects the payer, need it. Requests without that field can leave the beta header off.